**Pull request description: provision the CRM credential with the Anthropic Python SDK**

*Summary.* This change adds one `oauth2_jwt_bearer` credential to our Claude Tag Bundle through the Claude Tag API (beta, Claude Enterprise organizations only). With this type, Claude Tag exchanges a signed JWT for an access token.

```python
from pathlib import Path

import anthropic

client = anthropic.Anthropic()

credential = client.beta.organization.claude_tag.bundles.credentials.create(
    "capp_011CZkZjLP1cWxj5EtMmdgbq",
    display_name="Customer records",
    allowed_hosts=["crm.example.com"],
    auth={
        "type": "oauth2_jwt_bearer",
        "private_key": Path("private-key.pem").read_text(),
        "token_endpoint": "https://login.example.com/oauth2/token",
        "issuer": "crm-client",
        "audience": "https://login.example.com",
    },
)

print(credential.id)
```

*What goes where.* The first argument, starting with `capp_`, is the Bundle ID, and the last line prints the ID of the new credential. Apart from `type`, `auth` carries only the four required fields. `private-key.pem` must hold an unencrypted RSA key in PEM format; it is the secret. `issuer` and `audience` become the `iss` and `aud` claims. The token URL satisfies the rules: HTTPS, with no query, fragment, username, or IP address.

*Deliberate omissions.*

- `login.example.com` is absent from `allowed_hosts`. The exchange request comes from Claude Tag, not from Claude, so the host isn't needed there.
- `path_prefixes` is not set, so every path on `crm.example.com` matches. An empty list behaves the same way, and JSON `null` is stored as an empty list.

*Reach.* The credential applies when a request from Claude matches both host and path, uses HTTPS, and targets port 443. The HTTP method doesn't matter, so reads and deletes are treated alike.

*Open item for the reviewer.* We need to confirm whether the token response contains an `instance_url`, as Salesforce's does. If it does, only that URL's host gets the access token, and we must list that host or no request will carry the token.